**Q: Our providers hate getting a letter that only says "send more information." When Anthropic's prior authorization skill puts a request on hold, how detailed is the ask meant to be?**

It is meant to be detailed enough to act on. A request left pending with a call for more documentation is "pended" in the Prior Authorization Review skill, which is in Anthropic's anthropics/healthcare repository. The skill's Decision & Notification subskill gives Claude this hint: "Actionable pend requests: Specify exact documents, dates, details needed." Its quality checklist backs this up by requiring that documentation requests be specific when a request is pended. The final summary for a pending outcome shows the pending status, a response deadline and the list of required documentation.